**It works for everyone except the person who runs apps as administrator**

Nadia, a QA lead, habitually starts programs as administrator. Her teammates connect to the test server from Claude Desktop, while she gets "Ask your IT team to fix the configured SSH program".

Their Windows laptops use a per-user OpenSSH client, named by an `sshClientPath` that starts with `%LOCALAPPDATA%\` (Claude Desktop 4.4212.0 or later). Such a client makes the connection only if Claude Desktop runs without administrator rights, so Nadia reopens the app normally.

Location matters as well: with every link and junction followed, the path must resolve to a file in `AppData\Local` under the signed-in user's profile folder. Claude Desktop checks where the client is, not who can write to its folder, so her IT team must make sure that no other user can.